The absence of a deletion event in the Activity Feed does not prove that a file still exists in Anthropic's Compliance API. A chat removed by the organization's retention policy leaves no chat-deletion activity behind. A file that went away together with its chat gets no `claude_file_deleted` entry. For that reason, reconciling a file that returns 404 includes a search at the chat level, for `claude_chat_deleted`.